**Unparseable or non-object schema values in Claude Code**

A schema for a non-interactive Claude Code run can be turned away before it ever reaches JSON Schema compilation, in two ways. Text that doesn't parse as JSON at all draws `Error: --json-schema is not valid JSON`. Text that parses correctly but is something other than an object draws `Error: --json-schema must be a JSON object`. Reading which message appeared tells you whether the syntax or the type of value is wrong. Both come from the pre-compilation checks on the `--json-schema` flag.